Anyone on the five-person team behind a chess-puzzle app can push straight to main, and strangers can interact with its public repository. The team wants its GitHub Actions job to reach Claude without a stored secret, and asks what could go wrong.

The Admin API's workload identity federation (WIF) fits: a federation rule matches claims in the job's GitHub token and lets the job act as a service account. Two precautions make such a rule safe. First, the rule's `match` keeps the event among its claims, because outsiders can start some other events on main:

```python
"claims": {"repository_id": "<repo-id>", "repository_owner_id": "<owner-id>",
           "ref": "refs/heads/main", "event_name": "push"}
```

Second, the team protects the main branch, since every job that a push to main starts satisfies the rule. The Python SDK call is `client.beta.organization.federation.rules.create`, which needs an `org:admin` OAuth token.